Anthropic's clinical-trial-protocol skill (anthropics/healthcare repository) lists the preparation instructions for protocol Section 6.3. Where reconstitution applies, Claude gives diluent type and volume, mixing instructions, final concentration and stability afterward. Where dilution applies, it gives final volume, compatible diluents such as 0.9% NaCl or D5W, and incompatibilities. The list continues with special handling and personal protective equipment (PPE), the preparation area (biological safety cabinet, sterile compounding area), visual inspection with rejection criteria such as particulates or discoloration, and required label elements.